**Reference Card: From Task to Call in the Claude Files API (Java SDK 2.56.0 or Later)**

One accessor, `client.files()`, is the entry point for all five operations of the Claude Files API, which stores files so that messages can reference them by ID.

| You want to | Call |
|---|---|
| Store a file | `client.files().upload(...)` |
| See the uploaded files | `client.files().list()` |
| Read one file's metadata | `client.files().retrieveMetadata(fileId)` |
| Download a file | `client.files().download(fileId)` |
| Remove a file | `client.files().delete(fileId)` |

**Where `fileId` comes from.** `upload` returns a `FileMetadata`, and its `id()` method yields the string. The bottom three rows take that string as their argument. So does the builder for a document block:

```java
FileMetadata meta = client.files().upload(
    FileUploadParams.builder()
        .file(Paths.get("/path/to/doc.pdf"))
        .build());

DocumentBlockParam doc = DocumentBlockParam.builder()
    .fileSource(meta.id())
    .build();

// when the file is no longer needed
client.files().delete(meta.id());
```

**Headers.** Send none for this API. If `files-api-2025-04-14` turns up in older code, it is the beta header from before the Files API left beta. The headerless calls on this card depend on SDK 2.56.0 or later.

**Why the old header still matters.** It affects what comes back about expiry, the optional time limit set at upload (a limit that does not guarantee deletion). A request that carries `files-api-2025-04-14` is given the expiry value only when the file has one. Leave the header off and read `expiresAt()` on the `FileMetadata`.